**Removing a file with a Foundry API key**

Someone using Claude through Microsoft Foundry deletes a file by placing the Foundry key in a header called `api-key`. The curl example for this platform uses that header in place of an `Authorization: Bearer` header. The hostname is the resource name followed by `.services.ai.azure.com`:

```bash
curl https://$ANTHROPIC_FOUNDRY_RESOURCE.services.ai.azure.com/anthropic/v1/files/$FILE_ID -X DELETE -H 'anthropic-version: 2026-10-21' -H "api-key: $ANTHROPIC_FOUNDRY_API_KEY"
```

The command is the Microsoft Foundry version of Delete File, which the Claude API documents in its beta reference.